**Q: The written grant is silent on a point. Can a license be implied anyway? How does claude-for-legal handle that?**

The answer depends on the legal system, according to the `/ip-clause-review` skill in the ip-legal plugin of Anthropic's claude-for-legal repository. It says common-law jurisdictions may read in an implied license where the written grant is silent, while civil-law jurisdictions tend not to. Both halves are hedged ("may" and "tend not to"), so neither is stated as a fixed rule. The skill tells Claude to raise the implied license issue in the jurisdiction note of its memo when the agreement implicates it, and to state there which jurisdiction governs the agreement.